**From "something edited turn 2" to the function that did it**

A 400 from Claude Mythos 5.1 reports that content is missing starting at `messages.2`, and the developer wants the guilty function. No preserved-thinking response from the Claude API supplies it, whether the 400 text, the diagnosis header or `input_transformations`. The function is found by scanning the codebase, guided by a diff of a pair of consecutive requests that shows the actual change. The starting position in the request comes from two hint fields, `pattern` and `changed_validated`, in the unpublished `anthropic-thinking-prefix-mismatch` header, which is not always present.